The Rill plugin's skills, offered in the Claude marketplace for the Rill business intelligence platform, can be activated in two ways. They load automatically when the user works on Rill project files. A user can also invoke them directly with a prompt, for example "Build a canvas dashboard summarizing sales by region".